Before a developer serves Anthropic's sample trip-planning chat to anyone beyond their own machine, real authentication has to go in front of all four of its routes. Nothing in the demo identifies users: there are no accounts, only a cookie linking a single browser to a single Managed Agents session. For that reason localhost is where it is meant to run, and anyone forking it is told to keep its three existing safeguards (session ownership, request origin, and model override checks). This guidance comes from the README of the road trip planner quickstart, `managed-agents/roadtrip-planner` in anthropics/claude-quickstarts.